A device that wants to show the time or greet its user gets the data for both as soon as it connects to the Claude desktop app over Bluetooth LE. The user's first name from their account comes in a message such as `{ "cmd": "owner", "name": "Felix" }`. The clock comes as `{ "time": [1775731234, -25200] }`, where the first number is epoch seconds and the second is the timezone offset in seconds. These are the owner message and the time sync, the two one-shot-on-connect messages of the Hardware Buddy BLE Protocol.